To connect a Claude API user profile with a record in your own system, store your identifier on the profile, such as the database key of the end-user's row. Anthropic attaches no meaning to that string and performs no uniqueness enforcement on it. The length must fall between 1 and 255 characters, and the optional field for it is `reference_id` within `external_user_details`.